**Confirmations don't form a queue**

Confirmations for async tools in Claude Managed Agents (beta, header `managed-agents-2026-04-01`) carry no ordering guarantee. Async tools are tools the agent calls from scripts, and several of those calls can be waiting on you at once. Allow one, and it can start even though a call made before it is still pending. Plan for any start order among calls that need confirmation.